Two complaints reach the team behind a database helper built on Claude. Diagnoses of slow queries feel thin and skip obvious causes. Meanwhile, the button that renames columns is slower and pricier than such a small job deserves.

Both complaints point to effort, the Claude Platform setting that changes how readily and how deeply Claude thinks. Thinking is the reasoning that Claude does before it writes an answer. The team raises effort for query diagnosis, since shallow answers are the sign that more is needed. It lowers effort for the renaming feature, since that is the remedy when routine requests cost too much or take too long.

Sometimes only one turn is unusual, such as a single hard question in an otherwise simple chat. For one hard or routine turn, the developer can steer thinking from the prompt.